A genealogy site is moving its administration job off a stored API key. The admin has already set up access in the Claude Console, and the engineer needs to know what the runner's environment should contain and what must go.

These Workload Identity Federation variables point the Anthropic SDK or the `ant` CLI at the `org:admin` federation rule and its target service account:

```bash
export ANTHROPIC_FEDERATION_RULE_ID=fdrl_...
export ANTHROPIC_ORGANIZATION_ID=00000000-0000-0000-0000-000000000000
export ANTHROPIC_SERVICE_ACCOUNT_ID=svac_...
export ANTHROPIC_IDENTITY_TOKEN_FILE=/path/to/jwt
unset ANTHROPIC_API_KEY ANTHROPIC_AUTH_TOKEN
```

`ANTHROPIC_IDENTITY_TOKEN` can replace the file variable. The last line matters for this migration. `ANTHROPIC_API_KEY` and `ANTHROPIC_AUTH_TOKEN` both take precedence over federation, so a leftover key on the runner would be used in place of the rule.